The director of a small community lender in the Midwest worries that her institution has made too few loans to train a useful predictive model. Pacific Community Ventures (PCV) started an effort aimed at data volume: a data commons, meaning a shared pool of lending data from community development financial institutions (CDFIs) across the country. PCV launched it in June 2026. Chief Data Officer Sachi Shenoy told Anthropic that month that PCV invited CDFIs nationwide to contribute de-identified historical data and bring it all into the commons to get adequate data volume. The next step was still ahead as of that conversation: Shenoy said PCV will then train a much larger predictive financial model on the amalgamation of all those data sets.